On sHTTP, a missing SSE stream capability on just one side, client or server, is enough to stop notifications from being delivered. A Model Context Protocol (MCP) client in that environment never receives word that its task was created. SEP-1686, the Tasks proposal dated 2025-10-20 and now kept as a historical record, offers a workaround with two caveats: it is nonstandard, and the attempts may be wasted against a server that has no task support. The workaround is to poll proactively, spacing attempts with exponential backoff, through the `tasks/get` method.